**When a sandboxed Bash command can't reach a Claude Code session's inbox socket**

A Bash command that tries to post into its own Claude Code session from within the sandbox has a prerequisite: it must be able to connect to the inbox socket that receives cross-session messages. Whether it can is decided by how the sandbox treats Unix sockets. If such a command fails to connect, the settings to check are `sandbox.network.allowUnixSockets` and `sandbox.network.allowAllUnixSockets`.